Ingrid runs developer tooling for a logistics company. A while ago she saved a handout of tips for new Claude Code users, covering keyboard shortcuts, slash commands and file paths. Forty engineers start a trial on Monday, and she plans to forward her saved copy unchanged.

Her handout came from the Claude Code champion kit, the Claude Help Center guide for people who help their team adopt the tool, and it needs a check first. Claude Code is updated frequently, so version-specific details in the kit should be verified against the official documentation at code.claude.com/docs before the material is distributed internally.

Ingrid goes through the specifics in her copy, such as Shift+Tab for plan mode, the `/init` command and the `.claude/skills/<name>/` path, and compares them with the current documentation. For skills she uses code.claude.com/docs/en/skills. She also confirms her getting-started steps against code.claude.com/docs/en/quickstart before sending anything.